**Two repos, both "Claude on Google Cloud", different imports. Is one wrong?**

*Reviewing code across teams. One repo imports `AnthropicVertex`, the other `AnthropicGoogleCloud`. Should I standardize on one?*

Both can be correct, because Google Cloud has two separate Claude offerings and the Anthropic Python SDK gives each its own client. Check which offering each team uses:

| Offering | Client | Install |
| --- | --- | --- |
| Claude Models on Google Cloud (Google managed) | `AnthropicVertex` | `pip install "anthropic[vertex]"` |
| Claude Models on Google Cloud (Anthropic managed) | `AnthropicGoogleCloud` | `pip install "anthropic[google_cloud]"` |

For the repo on the Anthropic managed offering, keep in mind that `AnthropicGoogleCloud` is in beta. It takes a workspace ID, which you supply either as the `workspace_id` constructor argument or through the `ANTHROPIC_GOOGLE_CLOUD_WORKSPACE_ID` environment variable.